**Q: Which single-agent-loop scripts compare two eval runs and predict the next run's token use?**

Those are `compare.py` and `estimate.py`, in the single-agent-loop skill of Anthropic's single-agent-loop-kit repository.

```text
scripts/compare.py <flow dir> <before> <after>
scripts/estimate.py <flow dir> <measured variant> --reps N
```

`compare.py` puts two runs side by side on task completion, latency, model calls, tokens and cost. It lists the tasks whose writes or routes changed and says whether the change holds. `estimate.py` estimates the tokens the next run will use from a run already measured, and with `--actual <variant>` it shows the estimate next to what a finished run used. The flow dir has one subfolder per variant. It is `.claude/hillclimb/<name>/` unless the team keeps results somewhere else.